The new look in Claude, a beta layout rolling out gradually on Free, Pro, Max and Ultra plans, runs on a defined set of platforms. Among browsers, it works in recent versions of Chrome, Edge and Firefox, and in Safari 26 or later on Mac. Among desktop apps, it works in Claude for Mac, and in Claude for Windows and Claude Desktop for Linux at version 6.0 or later. Phone browsers, iPad browsers and Claude for Android don't offer it.